**Worked example: raising the materiality threshold in the corporate-legal plugin**

An in-house M&A counsel using the corporate-legal plugin from Anthropic's claude-for-legal repository wants a higher materiality cutoff and types `/corporate-legal:customize`, the skill for changing one profile setting.

*Locating the setting.* Materiality thresholds for contract value, headcount and revenue belong to the M&A module group. The same group holds the trusted data room platforms, the trust level for AI bulk review (Luminance / Kira), and the deal-team briefing cadence.

*Making the edit.* The skill tells Claude to ask what the user would like to adjust, display the current value, request the new one, describe the downstream effects, obtain confirmation, and only then write to the config. Claude is to take one change at a time instead of re-asking the entire setup interview.

*Explaining the effect.* For its illustrative move from $250K to $500K, the skill supplies this wording:

> `/diligence-issue-extraction` and `/material-contract-schedule` will now treat $500K as the cutoff. Existing findings stay as logged; re-run if you want the new threshold applied retroactively.

Findings already recorded are therefore untouched, and counsel has to run those skills again to see earlier work under the new figure.

*A variation.* Suppose the profile's risk posture is aggressive and counsel asks for a $25K threshold instead. The skill names that pairing as an internal inconsistency and directs Claude to flag the tension. Its other example of such a conflict is the Public Company module being off while "SEC counsel" appears in escalation.